# Spot the Errors: Correcting a Team Wiki Entry on Threshold Compaction

A teammate drafted four sentences about threshold compaction, the beta feature that makes the API summarize older context once a conversation reaches a token trigger. Each sentence contains a mistake.

**Draft:** "Google-managed Google Cloud supports fewer models than Anthropic-hosted Foundry."
**Correction:** The coverage is identical. Claude Models on Google Cloud (Google managed) and Microsoft Foundry (hosted on Anthropic) both offer the feature in beta through the Messages API on one shared set of 17 models, across the Claude Fable, Mythos, Opus, Sonnet and Haiku families.

**Draft:** "On those two platforms, only 5-series Opus and Sonnet models qualify."
**Correction:** Several 4-series versions qualify too. The Opus list runs Claude Opus 5.6, 5.5, 5, 4.8, 4.7 and 4.6. The Sonnet list runs Claude Sonnet 5.6, 5.5, 5 and 4.6.

**Draft:** "Adding the `compact_20260112` edit is all a Messages API request needs."
**Correction:** The edit in `context_management.edits` is the opt-in, but the request must also send the beta header `compact-2026-01-12`. That header is listed for the Messages API and for no other API.

**Draft:** "The summary stays on the server and the client never sees it."
**Correction:** Compaction runs on the server, but its results are handed back in the API response. They make a stateless round trip through that response, which is the detail given alongside the feature's zero data retention status: eligible, with restrictions for Covered Models.